**Decision guide: which component of the Intuit Developer plugin applies?**

The Intuit Developer plugin for Claude lists two included components, `build-quickbooks-app` and `connect-to-intuit-developer-platform`. Their listed uses divide along one question: is the task about reaching the Intuit Developer Platform, or about building with QuickBooks through it?

**When the task is reaching the platform.** The listing says that `connect-to-intuit-developer-platform` connects Claude Code or Codex to the Intuit Developer Platform and diagnoses platform-session access. It is the listed choice in these situations:

- You are making the first connection.
- You are going through browser MCP OAuth, which is browser-based authorization for an MCP (Model Context Protocol) connection.
- The login window is missing.
- The state is `needs-auth`.

**When the task is the integration itself.** The listing says that `build-quickbooks-app` is for building or integrating QuickBooks through the Intuit Developer Platform. It is the listed choice in these situations:

- You need to read, create, update or confirm a workspace or an app.
- You are working with credentials or `properties_id`.
- You need to register a redirect URI, the address that receives the browser after authorization.
- You have a redirect URI mismatch.

Authorization-related terms appear on both sides. Browser MCP OAuth and a missing login window are listed under the connection component, while credentials and redirect URI problems are listed under the build component. Each set of uses above is partial, since the listing's descriptions continue beyond these items.